**Q: Why do some types in the Anthropic SDK for Rust lack `new()`?**

The repository's CLAUDE.md sets the rules. A type requiring two or more values has a `builder()`, which sets each by name, and no `new()`. A type whose only value is a boolean, a date or nullable has no `new()` either. A tagged union that callers send has a function for each variant that takes at most four values, no two of one type:

```rust
ContentBlockParam::text("Hi")
```

The spec's `x-stainless-rust-positional-constructor` makes exceptions.

`new()` takes required values as `impl Into<…>`, in the spec's order. Optional values are chained setters, which usually take an `Option` too. A number or boolean that is sent takes its exact type, because `true` converts into a number.